**How is Claude Fable 5.2 supposed to tell a flaky tool from access we revoked on purpose?**

Spell out the difference in the system prompt. Anthropic's suggested "Finishing work" text, which discourages Claude Fable 5.2 from stopping early, sorts problems into two groups.

Ordinary obstacles include errors, timeouts and failing tools. The model should diagnose them and work through them with the access it already has.

Deliberate blockers are limits someone clearly decided on: a file marked not to be touched, access that was intentionally withheld, or a safety guardrail. Your revoked access belongs here. The model should leave the blocker alone, say plainly what it found, and look for another safe way to finish. Treat the suggested wording as a starting point and adapt it to your use case.